**Got a `503` while adding a credential to a Claude Tag Bundle, sent the same call again, and now it's a `409`. Did I break something?**

Probably not. In the Claude Tag API (beta, Claude Enterprise organizations only), a resent request to add a credential can come back with status `409`, the code `credential_already_exists`, and this message:

```text
another credential of the bundle has the same allowed_hosts and path_prefixes
```

The Bundle already holds a credential with those hosts and path prefixes. After a resend, that credential is usually the one your first request stored, so there is nothing more to do. You can find its ID in `error.details.credential_id`. This reasoning applies only to a resent add request. In other cases the matching credential might hold someone else's secret.